**Q: I'm a solo user on Pro. I always figured Claude plugins were a business feature for Team or Enterprise customers. Am I out of luck?**

You're covered. Plugins, which are groups of files that teach Claude how to do a specific job, are available to all paid plans: Pro, Max, Ultra, Team, and Enterprise. Pro is on that list, so you can use plugins without moving to a Team or Enterprise plan.

One sharing option is plan-specific. Selecting Share to give a plugin to specific people is a Team and Enterprise feature. Other ways to pass a plugin along include sharing it as a `.plugin` file or hosting it on GitHub.